The new projects experience can give one project two entries in a Usage and Cost Analytics API report grouped by project (beta, Claude Enterprise). A project that was upgraded to that experience can be listed under two IDs, so it can have two rows. Before charging costs back, don't assume that each distinct `claude_project_id` value stands for a different claude.ai project.